Pulling action items out of meeting notes and synthesizing those notes is the first use suggested for Mem, the AI notebook, on its Claude Marketplace listing. Task management and prioritization are on the same list, along with content development and deep research. Two entries concern stored knowledge: building a knowledge repository and personal knowledge management, abbreviated PKM.